Behavioral monitoring, as described in Anthropic's guide "Zero Trust for AI agents", determines whether an agent's actions are normal or suspicious. It differs from observability, which captures what agents do. Logs and traces supply the data, but the guide says that detecting compromise requires understanding baseline behavior and identifying deviations from it. Effective monitoring, by its account, "moves from reactive investigation to proactive threat detection."